Kwame maintains an iOS app where music teachers meet students over Zoom. The bug he is chasing has no pattern: sometimes a meeting update triggers his code twice, and sometimes it never arrives.

The Meeting SDK iOS preflight runbook, in the partner-built Zoom plugin for Claude, has a branch for this in its fast decision tree. Random event behavior points to listeners that were attached multiple times or detached too early. A listener here is code registered to react to SDK events.

Kwame can trace where each listener is added and removed. The same runbook places handler registration in the first lifecycle step, with SDK initialization, and places removal of listeners and subscriptions at component or app teardown. A listener added again elsewhere, or removed before teardown, is worth examining first.